**Q: In the Claude Code terminal I hit Ctrl+B when a long command is holding things up. What's the equivalent from the TypeScript Agent SDK, and how do I kill the thing later?**

The equivalent is `backgroundTasks(toolUseId?)` on the `Query` object. It takes the running Bash commands and subagents that the current turn is waiting on and moves them to the background, just as Ctrl+B does in the interactive terminal. The `toolUseId` argument is optional, the promise resolves with a boolean, and TypeScript SDK v0.2.139 or later is required.

To end a background task that is running, pass its ID to `stopTask(taskId)`:

```typescript
await q.backgroundTasks();
// taskId is the ID of a running background task
await q.stopTask(taskId);
```